`stream.Next()`, `stream.Current()` and `stream.Err()` are the three methods that drive streaming in the Anthropic Go SDK. The stream comes from `client.Messages.NewStreaming`, which accepts a context and an `anthropic.MessageNewParams`. `Next` serves as the loop condition, `Current` returns the event at hand, and `Err` is consulted once the loop is over to catch any stream error.

```go
stream := client.Messages.NewStreaming(context.TODO(), anthropic.MessageNewParams{
	Model:     anthropic.ModelClaudeOpus5_6,
	MaxTokens: 1024,
	Messages:  messages,
})
for stream.Next() {
	event := stream.Current()
	fmt.Printf("%+v\n", event)
}
if stream.Err() != nil {
	panic(stream.Err())
}
```